**Products** is an optional step in Claude for Government setup. It sets which Claude products your members can sign in to, such as Claude Desktop, Claude Code, and Claude for Microsoft 365. The step is part of the tenant setup wizard when the tenant has one active organization. With more than one active organization, each organization's owner completes **Products** in their own organization setup wizard.